**Context for complex problems, decisions and action**

Reasoning through complex problems, making informed decisions and acting faster are the three things Anthropic says Claude can help users with once it has their working context. According to Anthropic's October 16, 2025 post, that context comes from the user's documents, communications and calendar, and it makes Claude a more effective collaborator. The tool that provides the access is the Microsoft 365 connector for Claude.